**Moving a Python tool off `@function_tool` without rewriting it**

Business logic survives a move from the OpenAI Agents SDK intact. In the function below, the limits table, the lookup and the receipt rule all stay as written.

```python
from agents import function_tool

@function_tool
def check_policy(category: str, amount: float) -> dict:
    """Look up the expense policy for a category. Returns the approval limit. Valid categories: meals, travel, software, other."""
    limits = {"meals": 75.0, "travel": 500.0, "software": 200.0, "other": 50.0}
    return {
        "category": category,
        "limit": limits.get(category.lower(), 50.0),
        "requires_receipt": amount > 25.0,
    }
```

What changes is the wrapping around that logic. In the Claude Agent SDK, the single `@function_tool` decorator is replaced by two pieces imported from `claude_agent_sdk`: the `@tool` decorator and the `create_sdk_mcp_server` function.